**Viewing and adding the workspaces of a federation rule in Python**

A federation rule has its own set of workspaces, reached at /v1/organizations/federation_rules/{federation_rule_id}/workspaces. In the Anthropic Python SDK's beta namespace, a GET on that path shows the set as a `SyncPageCursor[BetaFederationRuleWorkspace]`, and a POST attaches another workspace and yields a `BetaFederationRuleWorkspace`. The POST method is called `add` rather than `create`. It sits beside `list` on `client.beta.organization.federation.rules.workspaces`.

```python
workspaces = client.beta.organization.federation.rules.workspaces
attached = workspaces.add(federation_rule_id, **params)
current = workspaces.list(federation_rule_id, **params)
```